Tomás is adding Claude's one-approval administrator setup to a helpdesk product. He has sketched a long-lived credential with renewal logic, assuming Claude will come back later to adjust the customer's settings.

He can drop that design. In express admin setup for Enterprise Managed Auth, the feature on Claude Team and Enterprise plans that connects an organization's users to a connector without individual OAuth consent, Claude uses the setup access token once and doesn't store it. The token carries the `ema_issuer:manage` scope, and its single use is the `PUT` that delivers the trusted issuer URL to the `ema_setup_endpoint` named in the token response.

His token endpoint should return no refresh token for this grant. His setup endpoint still checks on every call that the token carries the scope and that the approver administers the workspace.